Imagine a chat app whose user asks a question that `claude-haiku-5-5` declines through the Claude API. The app notices the `refusal` stop reason, passes the identical request to `claude-sonnet-5-5`, and gets a reply. When the user sends a follow-up, the app addresses it to `claude-sonnet-5-5` again. Those three moves (detecting the refusal, sending the request to a second model, keeping the conversation there) make up retrying a refused request on another model in your own code.